The `matters/` folder of Anthropic's claude-for-legal product-legal plugin holds all matter data, with one subfolder per slug (a matter's short name):

```
~/.claude/plugins/config/claude-for-legal/product-legal/matters/
└── <slug>/
    ├── matter.md
    ├── history.md
    ├── notes.md
    └── outputs/
```

`matter.md` records the client, counterparty, matter type, key facts and overrides. `history.md` is a dated log of events, decisions, drafts and reviews, while `notes.md` holds free-form working notes. The `outputs/` subfolder is optional and stores skill outputs for that matter.